**Submitted our Enterprise Frontier Safeguards application. Anything to do besides wait?**

Yes, there are two useful jobs. If your company intends to accept the Enterprise Frontier Safeguards (EFS, in beta) terms, begin preparing for the program requirements now, since meeting them can take time.

Also keep an eye on the application's page in Anthropic's Verification Portal. It tells you when to expect a decision and lists anything that you have to answer or try again. Review can take several weeks.

The decision itself comes by email from Anthropic. On Claude Platform on AWS or Claude Models on Google Cloud (Anthropic managed), that email might not reach you, so check the portal too.